# Questions and Answers About Replay Theater

**What is Replay Theater?**
It is a mod for Claude Code, meaning a plugin with a hooks module that can draw its own interface. With it, a user walks through the file edits from Claude's most recent editing turn, viewing one diff at a time.

**Where does it live, and why was it shared?**
The mod is in the `claude-code/mods/replay-theater` folder of the anthropics/claude-code-playground repository on GitHub. It serves as an example of recording tool calls without changing them and providing a pane with buttons to review them afterwards.

**How does it capture edits?**
It records from the `tool.call` hook and always hands the call onward with `next(e)`. Because recording happens when the tool is called, an edit that the user then denies, or that fails, still shows in the replay.

**How does it know which edits belong together?**
The hooks `turn.start` and `turn.complete` group the work by turn. Subagent turns are skipped in that grouping, and edits made by subagents appear in the main turn's replay.

**Does a new turn erase the replay?**
Only a turn that edits files replaces it. After a turn with no edits, the previous replay is still available.

**Does the mod use a model when it runs?**
No. Replay Theater itself does not call a model. Claude was involved in making it: the mod was built with Claude in Claude Code, and the test runs and screenshots used Claude Sonnet 5.